**The `.worktreeinclude` file**

A `.worktreeinclude` file lets new worktrees include files that Git ignores, such as `.env`. It applies to Claude Desktop Code tab sessions that run with **Worktree** on, where each session gets its own Git worktree, an isolated copy of the project. Create the file in your project root:

```
<project-root>/.worktreeinclude
```